Some tasks depend on things that live on your own computer, such as local files, MCP servers, tools, or project configuration, yet you still want to follow them from another device. In Claude Code, that need is met by Remote Control. Nothing moves to the cloud VM that a cloud session would use. The session stays on your machine with all of those resources in reach, and the phone or browser only shows and steers it. It works as long as the computer is on and the `claude` process is alive.